**How to move an identity provider to HTTPS before a self-hosted Claude Managed Agents upgrade**

This procedure is for self-hosted Claude Managed Agents deployments that upgrade from release 0.17.0 or earlier and have an `issuer_url` beginning with `http://`. The new release won't start until that identity provider is served over HTTPS. The one exemption is the mock sign-in provider from the quickstart.

Resource ownership is the thing to protect during the move. The server identifies a resource's owner by two values: the `name` of the issuer entry, and the caller's subject, meaning the ID picked out by `subject_claim`. If the provider, the entry `name`, or the subjects change, callers can be locked out of their own resources or can take over another person's.

1. **Compare subjects.** Confirm that each caller gets the same subject at the HTTPS address. If any caller differs, stop here and follow the documentation in the new release's archive.
2. **Update rules in your other services.** Wherever a rule matches the issuer's URL, add the HTTPS URL. An overlooked deny rule stops applying without any warning. Look in four places:
   - the rules and grants of your own authorization service
   - rules on the `actor_iss` claim in agent tokens
   - rules on headers populated with `from: creator_issuer`
   - rules on `principal.issuer` in callback requests for short-lived tokens
3. **Switch both sides together.** Change the provider's `iss` claim and the `issuer_url` of the release that is running now at the same moment. For as long as the two disagree, the server rejects every token from that provider.
4. **Carry the value forward.** Put the same `issuer_url` in the new release's settings.